**Our health system has locked Claude Tag down to approved channels and PHI-free tools. Are we done?**

Not yet. The admin settings for Claude Tag, the Claude app in Slack, control where Claude goes: they keep it away from channels and tools you haven't approved. They can't prevent an employee from typing protected health information (PHI) somewhere Claude can read it, and Anthropic's Business Associate Agreement doesn't cover Claude Tag. Two more measures address that gap. First, train everyone in the workspace that patient information must never be put in a public channel, in any channel Claude has been added to, or in a tool connected to Claude. Second, point your data loss prevention tooling at the approved channels so that mistakes get caught.